**Avoiding loss of cloud session files**

Unpushed work or files in a cloud session can be close to being lost, and since the Claude Code 2.1.359 release (January 5, 2027) some sessions have displayed a notice about it, with directions for keeping them. Archiving or deleting a session whose files aren't on GitHub began prompting a warning too, though just for some sessions on individual plans that were started without a repository. Both additions belong to Claude Code on the web.